**Q: Other side sent back a marked-up agreement. Fast way to see what matters?**

Open it in Microsoft Word and ask Claude for Word: "What did the counterparty change, and which revisions are dealbreakers?" The add-in reads the tracked changes in the open document, and it can summarize counterparty redlines (the other party's marked revisions) and flag the ones worth pushing back on.

Counterparty files carry a specific risk. Documents from external sources can hide instructions in text, comments, tracked changes, headers, or footers that trick Claude into unintended actions, so use Claude for Word only with trusted documents and read any confirmation of a risky operation carefully. Compare its view of the dealbreakers with your firm's standard positions, since it is not recommended for replacing legal judgment.